**Why an External Storage update can show identical old and new values**

An organization may set a field of its External Storage (its registered bucket) to the value it already held, and the Claude Compliance API feed still lists that field. A listed field therefore means "set by this update", which is not always a change. Comparing `previous_value` with `current_value` tells the cases apart, though either one is left out when the field held or holds no value. The field is labelled `"display_name"` or `"unspecified"` in `type`. These entries make up the optional `updates` array on `org_external_storage_updated`.